**Regulatory / sector-specific (category 6)**

The regulatory / sector-specific category of the launch review framework in Anthropic's product-legal plugin asks "Does this touch a regulated sector, audience, or jurisdiction?" Example sectors are health, financial services, children and students, insurance, telecommunications, employment and advertising. Jurisdictions include US federal, US state, EU, UK and other regions the product reaches. Accessibility and export-control regimes are considered where relevant. Claude is told to cite the controlling primary sources and verify currency, since regulated sectors and jurisdictions change frequently. The category is auto-skipped when users, sectors and jurisdictions match the existing product's.